To read a list of environments into a Terraform configuration, use the provider published at `anthropics/anthropic`, the Anthropic Terraform provider. That provider is public beta software, so breaking changes may require configuration updates. The environments come back in a read-only list named `items`, and the data source that supplies this list is called `anthropic_beta_environments`.